**Our stack uses InvokeModel on bedrock-runtime. Which Claude models there let me compact old turns and keep a verbatim tail?**

Sixteen models support keep-tail compaction in beta on Amazon Bedrock (bedrock-runtime):

- Claude Fable 5.2, 5.1 and 5
- Claude Mythos 5.2 and 5.1
- Claude Opus 5.6, 5.5, 5, 4.8, 4.7 and 4.6
- Claude Sonnet 5.6, 5.5, 5 and 4.6
- Claude Haiku 5.5

Compared with the Claude API's list, the two missing models are Claude Mythos 5 and Claude Mythos Preview. The feature summarizes older turns while you resend recent turns word for word. On bedrock-runtime you reach it through the InvokeModel API, with the `compact-2026-09-04` beta sent in the request body.